make-website is one of the three items included in the WeInc plugin for Claude. It is meant for moments when the user asks for a website, with requests such as "make me a website", "build a site for my business", "I need a landing page" or "a page for my event". WeInc's marketplace listing says that it builds a live-ready WeInc site in seconds.